**Mid-conversation system messages for application state changes**

A mid-conversation system message, a `role: "system"` entry added to `messages` in the Claude Messages API, can report something your application detected that Claude should treat as an operator-level fact. Examples include files that changed on disk, an auto-approve setting the user toggled, a change in available tools, and a remaining token budget that fell below a threshold. The feature works on supported models such as Claude Opus 5.6 and leaves the cached prefix unchanged.

```json
{"role": "system", "content": "utils.py changed on disk since you last read it."}
```